Researching and exploring ideas for user interface (UI) and user experience (UX) design is the task that one Claude marketplace connector is meant to support. It does so by connecting Claude with a platform of design references covering mobile apps, web apps and websites. That platform is Mobbin, and its listing invites users to "Connect Mobbin with Claude to better research and explore UI & UX design ideas."